Transcripts from every Claude app land in one table in an internal review dashboard, and its developer has been guessing each row's origin from the text. In Claude Enterprise organizations, the Compliance API already labels sessions in two ways: an ID prefix and a `product_surface` value that names the product.

| Session kind | ID prefix | `product_surface` values |
| --- | --- | --- |
| Local (on users' machines) | `clls_` | `cowork`, `claude_code`, `claude_science`, `claude_in_chrome`, and values starting with `office_agents` |
| Remote (in the cloud) | `cse_` | `cowork_remote`, `claude_tag`, `claude_projects` |

A `cowork` row is therefore Cowork on someone's desktop, while `cowork_remote` is Cowork in the cloud. The dashboard should sort on `product_surface`, matching `office_agents` as a prefix. Local session `id` values are to be treated as opaque strings, since their format might change without notice. Coverage is stable for Cowork, Claude Code and Claude for Microsoft 365, and in beta for the others.